After a reorganization at a design agency, the "Print Team" is now called "Brand Studio," and the operations lead wants the access group in the agency's Claude Enterprise tenant to carry the new label. He would like to do it from a script.

The Claude API has an Update RBAC Group endpoint for this. It changes an RBAC Group's name:

```
POST /v1/organizations/rbac_groups/{rbac_group_id}
```

Whether the call can work depends on where the group came from. A group provisioned by an identity provider has source type `"scim"`, and such a group cannot be modified via the API, so the rename will not go through that way. Groups created via the API have source type `"direct"`. He should find out which kind the Print Team group is before writing the rename step.